Before approving a new tool for his research group, a university lab manager keeps an inventory of exactly what it adds. A postdoc has asked for help from Claude with federated learning work, and the manager needs the precise names for his record.

The tool in question is the NVIDIA FLARE plugin in the Claude marketplace. Its listing shows six skills under "What's included":

- `nvflare-autofl`
- `nvflare-autofl-report`
- `nvflare-convert-huggingface`
- `nvflare-convert-lightning`
- `nvflare-convert-pytorch`
- `nvflare-diagnose-job`

He can group them by purpose. Three skills convert existing training code into an NVFLARE (NVIDIA FLARE) federated job, one each for Hugging Face, PyTorch Lightning and plain PyTorch. Two concern Auto-FL: `nvflare-autofl` handles optimization and `nvflare-autofl-report` produces the report. The sixth, `nvflare-diagnose-job`, addresses questions about why a job showed a failure signal.